**The final `assistant` message in a resuming batch request**

The closing `assistant` message of a resuming request gives Claude its earlier output, which it needs in order to continue. With Resumable Messages (beta) in a Message Batch, the request ends with exactly one such message. It holds the `content` blocks (C#, Go: `Content`) from every response in the turn so far, not only the most recent one. There is one exception: when no block is complete yet, the request gets no added message.